**When Kubernetes stops a runner pod too early**

Thirty seconds is all Kubernetes allows by default between `SIGTERM` and killing a pod. A Claude Code self-hosted runner, the process that runs cloud sessions inside your network, can need 80 seconds at default settings, so the pod may be stopped mid-shutdown. The fix is to lengthen this wait, known as the stop timeout, with `terminationGracePeriodSeconds`. Docker Compose names the equivalent setting `stop_grace_period`. This applies to self-hosted environments, a public beta available on Team and Enterprise plans.

```yaml
terminationGracePeriodSeconds: 90   # Kubernetes
```

```yaml
stop_grace_period: 90s   # Docker Compose
```